**A few things bug me in Claude Code for VS Code: I hit Escape by reflex and Claude stops, my message sticks in place while I read the reply, and I'd like control over the context indicator. Any settings for these?**

All three got a setting in Claude Code 2.1.330 (November 20, 2026):

- `claudeCode.escapeStopsClaude`: turn it off so that Escape does not stop Claude.
- `claudeCode.pinPrompt`: lets your message scroll away instead of staying pinned.
- `claudeCode.contextUsageThreshold`: sets when the context indicator shows.

These were added as VS Code settings, and each one handles a single behavior, so change just the ones that bother you.